A university Admin on Claude Enterprise opens the department filter while building a usage analysis and sees "D-204" and "D-310" where she expected words like "Finance." She has been checking a lookup sheet to tell them apart.

The filter in Claude smart reports displays the value that the identity provider sends in the attribute over SCIM, the provisioning route that syncs user data. Her identity provider is sending codes, so codes appear. The fix is to send a name, for example "Finance," rather than a code, unless the organization wants the code shown.

The values travel on two SCIM enterprise extension paths:

- Department: `urn:ietf:params:scim:schemas:extension:enterprise:2.0:User:department`
- Cost center: `urn:ietf:params:scim:schemas:extension:enterprise:2.0:User:costCenter`

Most identity providers can map user attributes to these paths in the SCIM app configuration. She asks the identity team to send readable names on the department path.